Access Transparency treats busy and new workspaces differently in the organization that carries Enterprise Frontier Safeguards (EFS) customers' traffic. It is the Compliance API record of Anthropic personnel's access to your data. In a workspace with existing traffic, requests sent shortly after it turns on can remain uncovered for their whole retention. Shifting the traffic to a new workspace removes that lasting gap, though recording there can still begin up to 2 hours late. Claude Platform, Claude Platform on AWS, and Claude Models on Google Cloud (Anthropic managed) all follow these rules.